# Worked example: adding Washington in the employment-legal plugin

Suppose an in-house employment lawyer uses the `employment-legal` plugin from Anthropic's anthropics/claude-for-legal repository, and her company is about to have employees in Washington. She runs `/employment-legal:customize`, the skill that edits one item in her practice profile (the plugin's saved configuration), and asks to add the state.

The setting involved is the jurisdictional footprint. It lists the states and countries where employees work, notes single-state or multi-state status and planned expansion, and drives which state-specific supplements apply.

The skill prescribes an order: show the current value, ask for the new value, explain the downstream effects, confirm, then write to the config. For the explanation step, the skill's own Washington example names four commands. `/wage-hour-qa` and `/termination-review` begin applying WA rules, `/handbook-updates` prompts for a WA supplement, and `/hiring-review` flags non-compete attempts in WA, which the example describes as unenforceable. The write happens after she confirms.

Claude is also told to flag any tension when a change would leave the profile internally inconsistent. The skill gives two cases: California in the footprint together with an aggressive non-compete posture, and an aggressive risk posture together with "every termination goes to outside counsel". Risk posture is a separate setting, either conservative, middle or aggressive, that governs the flagging of termination risk, restrictive covenant enforceability and leave accommodation.

If the lawyer wants to revise that posture too, it is treated as its own change. The skill works through one change at a time and does not restart the setup interview.